**Q: Is `reach: null` safe to ignore? And what about plugins with no scan at all? Our security lead wants tighter rules for the Claude Enterprise Plugins API inventory.**

`null` means unclassified, not `contained`. Two optional tests tighten the inventory; add either or both.

The first flags any plugin whose `reach` is anything other than `contained`. Beyond `remote`, that catches `privileged`, `null`, and any value added later, which a fixed list of values would miss.

The second flags any plugin whose `content_scan` or `content_scan.assessment` is `null`, meaning no completed scan is reported. Before enabling it, check your setup: where content scanning is off, this test can flag every plugin.